**Questions and answers for MCP host implementers**

*How long may a Model Context Protocol (MCP) client reuse a `tools/list` result?*
The result carries `ttlMs` and `cacheScope` hints, as do other list results and the results of `server/discover` and `resources/read`. The specification's caching utility defines how to follow them. A `list_changed` notification makes the cached list stale at once, regardless of remaining TTL.

*How does a host receive that notification for tools?*
If the server declares `listChanged: true` for tools, the host opens a `subscriptions/listen` stream with `toolsListChanged: true`. On `notifications/tools/list_changed`, it re-indexes its search catalog.

*What should tool search return under progressive discovery, where definitions load only on demand?*
The model should be able to pick name-only, name-and-description, or full-schema responses. Tools should be organized by source server to help the model reason about related capabilities.

*Why can chained tool calls still be expensive?*
With direct tool calling, each call is a round trip and its full result enters the model's context, so every intermediate result costs tokens and latency. One illustrative comparison puts this at about 100K+ tokens, against a script of roughly 200 tokens and a summary of roughly 15 tokens for programmatic tool calling, where model-written code runs the calls in a sandbox that the client must implement.

*Can sandbox code get typed results from a tool without `outputSchema`?*
For single-shot calls outside loops, the host can broker an `extract(value, ExpectedType)` helper along the stub-interception path used for MCP tool calls, keeping the sandbox off the network. A small model such as Claude Haiku or Gemini Flash does the coercion. It adds latency and can hallucinate or drop fields, so validate against `ExpectedType` first.